# Design note: who ends up with a Claude Tag bundle's access

Attaching a Claude Tag bundle to a Slack channel gives Claude that bundle's access there, so ordinary Slack actions can change who benefits from it. Three such actions deserve attention when placing a bundle with elevated credentials.

## Joining

Anyone who joins a public channel receives the access of the bundles attached to it. Public channels are open to everyone in most Slack workspaces, which makes the channel's join policy the control that actually governs the bundle. Elevated credentials belong in private channels.

## Sharing

When a channel is shared with another company through Slack Connect and Claude has been turned on in it, bundles attached directly to that channel apply. Bundles attached before the sharing began are included. Claude can use their connectors on behalf of the other company's people in the channel as well as your own.

## Renaming

A channel rule attaches a bundle to channels whose names fit a pattern such as `inc-*`. Matching uses the name, not the channel ID. After a rename, the channel gains the bundles of rules that fit its new name and loses those granted by rules fitting only the previous name, with full effect in new threads.

Consequently, any person able to rename a channel can move it into a pattern or out of one. A rename into the pattern also lets Claude use the bundle's federated connections in that channel, unless the channel includes a guest or is shared outside its workspace.

Two measures limit this. Keep elevated credentials away from broad patterns, and add a blocked channel pattern for name shapes that should never carry access. A blocked channel stays off-limits no matter which rules match it, except in some Enterprise Grid setups.